**Q: As a physician, I care most about safety. Has any doctor gone on record about how Anthropic handles it?**

One who has is Justin Norden, an MD and co-founder of Qualified Health, quoted on Anthropic's healthcare solutions page for Claude. His statement has two parts. First he sets the standard: "Safety is non-negotiable in healthcare." Then he gives his assessment of the company: "Anthropic has been a clear leader in building models with strong safety foundations." This is Norden's judgment, published by Anthropic as a testimonial among statements from healthcare organizations under the heading "Powering leading healthcare organizations."